**Planning conversation: should the app ask for offline access?**

Two engineers are adding signing in with Claude to their app, requesting only sign-in scopes.

**Ren:** We read the user's details once, when they log in. Is there anything to manage afterward?

**Ola:** For that case, the plain sign-in flow is all we follow. Without offline access, Anthropic makes no sign-in connection.

**Ren:** And if we later want a fresh ID token while the user is away?

**Ola:** Then the user has to approve offline access, which lets an app keep its access. That approval creates the connection, a record of a lasting link between our app and their Claude account. With it we can get new ID tokens and never prompt for another sign-in to do so.

**Ren:** What do we take on?

**Ola:** We would store refresh tokens. We would also field users asking whether we're linked, end access for one user when needed, and handle a refresh that worked before and now fails.

**Ren:** One customer's company linked our app for billing. Does the company own its employees' connections?

**Ola:** No. The company is managed as a linked customer. A sign-in connection belongs to the user, and each user gets no more than one with our app. Tokens from the sign-in that created it, and from all later refreshes, belong to that one connection.

**Ren:** Can we ship this to everyone?

**Ola:** We should weigh that first. Signing in with Claude is a Beta Service: prerelease software under our agreement with Anthropic and the Service Specific Terms. Endpoints, parameters and behavior can change during the beta, and it might not be suitable for production use.